**Writing our onboarding runbook. Step one says "obtain the WIF identity token from Anthropic and save it in the vault for future deployments." Does that look right?**

That step is wrong on two counts. With Workload Identity Federation (WIF) for the Claude API, the identity token comes from the identity provider you already operate, so Anthropic isn't its issuer. The token is also short-lived, which makes a copy saved for future deployments unsuitable.

SPIRE shows the actual flow. It issues the workload a JWT-SVID (a signed JSON Web Token) on demand through the SPIFFE Workload API, and the workload presents that token to Anthropic's token-exchange endpoint. A successful exchange returns an `access_token` starting with `sk-ant-oat01-`. Rewrite the step so the workload fetches its identity token from your own provider.